A coding bootcamp gives students an agent that helps manage practice projects on GitHub. The instructors are happy for it to use nearly everything the server offers, with one exception: it shouldn't be able to delete a repository. Listing every permitted tool by hand would be tedious.

Claude Managed Agents (beta) allows the short version. Tools from a Model Context Protocol (MCP) server are all enabled by default, so the developer omits `default_config` from the `mcp_toolset` entry and sets `enabled: false` on the unwanted tool:

```json
{
  "type": "mcp_toolset",
  "mcp_server_name": "github",
  "configs": [{ "name": "delete_repository", "enabled": false }]
}
```

Placed in the agent's `tools` array, this turns off `delete_repository` and keeps the rest enabled. The `name` is the bare tool name reported by the server, and further tools can be disabled with additional entries.